A call-center software company wins its first hospital client and tries to get its existing Claude organization approved for patient calls. The self-serve option is nowhere in the Claude Console, so the COO suggests negotiating a custom contract to get around it.

Negotiating won't unlock this organization. Earlier, to get Enterprise Frontier Safeguards (EFS), the company confirmed that the organization doesn't process protected health information (PHI). Anthropic added a record of that confirmation, and the record blocks HIPAA readiness by both routes: the Console's standard Business Associate Agreement (BAA) and a negotiated BAA. It also explains the missing option, because the Console hides the **HIPAA compliance** card for such an organization.

The way forward is a separate organization for the hospital workload, with HIPAA readiness enabled there. PHI must never be sent to a workspace that uses EFS.